**Q: I'm new to building Claude Code plugins and a bit nervous about hooks going wrong for other people. Any habits worth picking up early?**

The README for the plugin-dev toolkit's hook-development scripts offers five tips. Always test hooks before deploying them, so that you don't break user workflows. When a hook's behavior needs debugging, use verbose mode, the `-v` flag of `test-hook.sh`. Read the output of the linter, `hook-linter.sh`, for security and best-practice issues. Validate `hooks.json`, the hook configuration file, after any change, which is the job of `validate-hook-schema.sh`. Finally, create different test inputs for different scenarios: safe operations, dangerous operations and edge cases.